**Does `query()` start with no settings if I never set `setting_sources`?**

Q: I assumed the Python Agent SDK ignores everything under `.claude/` unless I opt in. Is an unset `setting_sources` a clean slate?

A: No, the default loads all three files. With `setting_sources` left unset in `ClaudeAgentOptions`, `query()` in the Python Agent SDK (`claude-agent-sdk`) reads user settings (`~/.claude/settings.json`), project settings (`.claude/settings.json`) and local settings (`.claude/settings.local.json`). That matches what the Claude Code CLI does.

One exception applies: when you set the `skills` option, `setting_sources` has a different default, so don't count on the three-file behavior in that case. If you want a specific set of files, write the list yourself, for example `setting_sources=["project"]` for the project file alone.